**Q: Where does `x-mcp-header` go in an MCP tool definition, and what header comes out?**

Put it directly inside the JSON Schema of the `inputSchema` property you want mirrored. In the Model Context Protocol (MCP) specification version 2026-07-28, its value becomes the name portion of an `Mcp-Param-{name}` HTTP header on the Streamable HTTP transport.

```json
{
  "name": "execute_sql",
  "inputSchema": {
    "type": "object",
    "properties": {
      "region": { "type": "string", "x-mcp-header": "Region" },
      "query": { "type": "string" }
    },
    "required": ["region", "query"]
  }
}
```

When this tool is called with `"region": "us-west1"`, the client adds `Mcp-Param-Region: us-west1` to the HTTP request. Network intermediaries can see header values, so sensitive parameters SHOULD NOT be marked this way.